Every month, Ingrid in finance operations runs a Ruby script that pulls her company's Claude usage and costs, then re-sorts the rows in a spreadsheet to see spending from different angles, including by parent organization.

Newer releases of the Anthropic Ruby SDK can take over part of that work. Version 2.2.0, released on 2026-10-23, added usage and cost reports by dimension and marked the older reports as legacy. Since her script predates that release, she should move it to the reports by dimension. Version 2.7.0, released on 2026-11-09, then added parent organization filtering and grouping to the usage and cost reports, which replaces her manual sorting by parent organization. She needs 2.7.0 or later for both.

Her developer colleagues got something from 2.2.0 as well, because that release also added support for message threads.